What separates a casual Claude Code user from a power user? Anthropic's answer has two parts: power users engineer the context that Claude works with, and they multiply themselves through agent orchestration. By orchestration Anthropic means "subagents, parallel sessions, and agents that finish long-running work while you're in a meeting." These two skills are the focus of the 90-minute workshop called "Claude Code: Advanced."